A skill can still appear in your Claude skills list after you removed it, and that is expected when another person shared the skill directly with you. For directly shared skills, in both claude.ai and the Claude desktop app, removal only switches the skill off. The entry is kept so that you can switch it back on when you want Claude to use those instructions again. Turning the skill off is the whole effect of selecting **Remove** on it.